When a team lead with delegated access to Claude Enterprise smart reports needs to cover different groups, departments, or cost centers, the new choices overwrite the old scope. The team lead keeps the reports they ran earlier, because a scope change leaves those available. To make the edit, an Owner, a Primary Owner, or someone in a custom role with both **Analytics** and **Identity & Access** permissions goes to **Analytics > Smart reports**, opens **Manage access**, and changes that person's selections.